A support-tools engineer worried that trimming his agent's history might leave it without a record of screens it had seen earlier. He asked which way of shrinking context loses less.

According to the README of the computer-use-best-practices quickstart in Anthropic's claude-quickstarts repository, summarization preserves more information than image pruning. A server-side summary keeps a textual account of what happened in the conversation. Pruning simply deletes old screenshots outright.

This is why the README singles out `cfg.image_prune_min`. Under the default `"interval"` strategy, the number of kept screenshots grows and then falls back to this minimum in an event called a rollover. The default is:

```
image_prune_min=3
```

The README's advice is to keep the value high enough that the model still has the visual context it needs right after a rollover.